To treat a Claude API rate limit differently from other failures in Rust, match on the call's result instead of passing it up with `?`. In the Anthropic Rust SDK (beta), failures arrive as a `CallError`, and those reported by the API appear as `CallError::Api`. The arm that catches a rate limit is `Err(CallError::Api(error)) if error.kind() == ApiErrorKind::RateLimit`.

```rust
match client.messages().create(params).await {
    Ok(message) => println!("{}", message.text()),
    Err(CallError::Api(error)) if error.kind() == ApiErrorKind::RateLimit => {
        eprintln!("Rate limited: {error}");
    }
    Err(error) => return Err(error.into()),
}
```